**Claude Docs sharing on Team and Enterprise plans**

On Team and Enterprise plans, Claude Docs lets you share a doc in three ways inside your organization: invite specific people, invite a group, or share with everyone in the organization. Sharing outside the organization is also possible, but only when an Owner allows it. Enterprise plans have one more default to know about, which is that email invitations are off by default there.